Setting `"strict": True` on a tool in the Anthropic Python SDK (`strict: true` in JSON) causes the Claude API to compile that tool's `input_schema` into a grammar. The compilation runs through the same pipeline as structured outputs, the feature for getting validated JSON responses. This is strict tool use, and in the tool definition below the whole `input_schema` object is what gets compiled:

```python
{
    "name": "search_hotels",
    "strict": True,
    "input_schema": {
        "type": "object",
        "properties": {
            "city": {"type": "string"},
            "check_in": {"type": "string", "format": "date"},
            "guests": {"type": "integer", "enum": [1, 2, 3, 4]},
        },
        "required": ["city", "check_in"],
        "additionalProperties": False,
    },
}
```